# EMUs: The Measuring Unit of PowerPoint XML

PowerPoint's OOXML file format expresses the position and size of slide elements in a small unit called the EMU. The PowerPoint XML reference in the pitch-deck skill, part of the Pitch Agent plugin in the anthropics/financial-services GitHub repository, gives four conversion factors for it.

| Familiar unit | EMUs |
|---|---|
| 1 inch | 914400 |
| 1 centimeter | 360000 |
| 1 point | 12700 |
| 1 pixel at 96 DPI | 9525 |

Converting into EMUs means multiplying by the factor, and converting out means dividing by it. A box 2 inches wide is 1828800 EMUs wide, and one 3 centimeters tall is 1080000 EMUs tall. The pixel factor carries a condition: 9525 is the figure for 96 DPI. The factors agree with one another, since 914400 divided by 12700 yields 72 points per inch and 914400 divided by 9525 yields 96 pixels per inch.

The reference also records the common dimensions of a 16:9 slide: 12192000 EMUs (13.333 inches) across and 6858000 EMUs (7.5 inches) down. Applying the other factors expresses the same canvas in each remaining unit:

- **Centimeters:** dividing by 360000 gives about 33.87 by 19.05.
- **Points:** dividing by 12700 gives exactly 960 by 540.
- **Pixels at 96 DPI:** dividing by 9525 gives exactly 1280 by 720.

These figures make raw XML values readable. An attribute of 12700 corresponds to one point, and a horizontal size of 12192000 spans the full width of the common 16:9 slide.